**Changing a listing's server URL after host approval**

Adding a server URL to your Connectors Directory listing, or editing one, once Anthropic has already approved your hosts means that you need to ask for approval a second time. Developers who use Claude's experimental file transfers with their MCP server can recognize the situation from the tool result, which includes the text "has not approved this connector's current address".